To learn when an organization role was created or last changed, read the two RFC 3339 date-time strings that the Claude API returns for it, which look like `2025-03-12T18:22:41.123456Z`. Creation time is in `created_at` and last-update time is in `updated_at`. Either value may be null, so parsing code has to handle that case for both. The fields come from Get Compliance Role, `GET /v1/compliance/organizations/{org_uuid}/roles/{role_id}`.